**The same note keeps appearing**

While a ported game engine's deferred work is being cleared, its lead programmer, Anders, sees nearly the same flagged problem in file after file. He wonders whether fixing each instance is the whole job.

The post-parity burndown prompt in Anthropic's Claude Code Migration Kit, `prompts/06-post-parity.md`, points further upstream. It works through the `BUG(port)`, `TODO(port)` and `PERF(port)` markers that a port left behind, and it treats repetition among them as evidence against the migration rulebook. In its words: "A recurring marker pattern is a rulebook indictment, same as ever: queue the amendment for me."

The instruction to Claude is to queue a rulebook amendment for the user who ran the prompt. In this case that user is Anders, so the repeated pattern reaches him as a queued amendment to the rulebook.